**Going through old `design_project_viewed` events for Claude Design. How can I tell an open from an export?**

Read the `surface` field, which names the kind of read:

- "project": the project was opened.
- "project_data": the full contents were read or made readable.
- "file": one of the project's files was read.
- "version": a saved version of the files, contents included, was read.
- "export": an authenticated export of the contents was requested.

Browsing version history that listed names without contents was not recorded. Keep in mind that `design_project_viewed` is a retired type in the Compliance API feed (`GET /v1/compliance/activities`). Project content reads are no longer recorded, and the events that you find date from when the type was active.